**Asking Anthropic to erase its copies of local Claude Code sessions**

You can request deletion of the copies Anthropic holds of Claude Code sessions that you ran on your machine using your claude.ai account. Be aware that the request may also clear your Remote Control sessions from claude.ai/code. Any leftovers on that page or in your archived sessions are removed with the usual cloud session deletion steps. To make the request, open **Settings** on claude.ai, search for **Delete sessions stored by Anthropic**, and choose **Delete**.